# The Read-Only Attributes of `anthropic_federation_rule_workspace`, Compared

In the Anthropic Terraform provider (`anthropics/anthropic`, public beta), the `anthropic_federation_rule_workspace` resource enables a federation rule for a workspace. It exposes four read-only attributes, which a configuration can read but does not set. All four are Strings: `created_at`, `created_by_actor_id`, `id` and `workspace_name`.

| Attribute | What it holds | Stated condition |
|---|---|---|
| `created_at` | When the workspace was enabled for the rule | None |
| `created_by_actor_id` | Tagged ID (`user_...` or `svac_...`) of the actor that enabled the workspace for the rule | If known |
| `id` | Tagged ID of the workspace the rule is enabled for | None |
| `workspace_name` | Workspace display name | Populated when listing; null in the enable response |

The four attributes divide into two pairs. One pair describes the act of enabling: `created_at` gives the time, and `created_by_actor_id` identifies who did it. That actor's tagged ID begins with either `user_` or `svac_`, and the attribute is documented as holding it only if the actor is known.

The other pair describes the workspace itself. The `id` attribute identifies the workspace by tagged ID, while `workspace_name` gives the name that is displayed for it. These two differ in availability. The display name is filled in when listing, but the response to the enable operation returns it as null.

Two of the four attributes therefore come with a documented condition: `created_by_actor_id` depends on the actor being known, and `workspace_name` depends on whether the data comes from a listing or from the enable response.